After her first overnight run of the long-horizon coding agent demo, a startup founder finds that the agent wrote no code at all and left no error to read.

`LEARNINGS.md` in the archived `anthropics/riv2025-long-horizon-coding-agent-demo` repository names an IAM mismatch as the primary cause of its first session producing zero code. The policy generated by the project's CDK stack, `AgentCoreBedrockInvokePolicy`, allowed only this resource:

```
arn:aws:bedrock:<REGION>::foundation-model/anthropic.*
```

The default model, `us.anthropic.claude-opus-4-6-v1`, is a Bedrock cross-region inference profile. Its ARN prefix is `us.anthropic.*`, and the wildcard `anthropic.*` does not match it. `InvokeModel` calls therefore failed silently with access denied. CloudWatch Logs permissions were also missing, so no error was ever visible. The documented fix is an inline policy that covers inference profiles.